**I've written Blender scripts for years, and a coworker keeps mentioning Blender MCP. My understanding is that it lets you work with Blender's Python API in plain language. Is that right, and does it claim to do anything else?**

That is right. According to its listing in the Claude marketplace on claude.com, Blender MCP offers a natural language interface with Blender's Python API. The listing names two benefits that come with that interface. The first is improved access to documentation. The second is that users can explore and understand complex setups. These are the listing's own claims about the plugin, which appears in the marketplace under the name Blender. Using the MCP Server also requires an add-on.